**Q: Am I right that scvi-tools registration info can be printed straight from `adata.uns`?**

Yes. The scvi-tools data preparation reference in Anthropic's Bio-Research plugin (repository anthropics/knowledge-work-plugins) views the registered data on an AnnData object by printing two entries of `adata.uns`. One key is `_scvi_manager_uuid` and the other is `_scvi_adata_minify_type`:

```python
# View registered data
print(adata.uns['_scvi_manager_uuid'])
print(adata.uns['_scvi_adata_minify_type'])
```

Registration here means the step performed by `setup_anndata()`, the function that registers data for a model, so this check belongs after that call. For an scVI model, the same reference pairs these two print statements with a separate call, `scvi.model.SCVI.view_anndata_setup(adata)`.